People who run a small business are told to use Intuit QuickBooks rather than a certain accounting plugin they may find in the Claude marketplace. The redirection appears at the end of that plugin's own listing, which otherwise describes bringing client books and firm permissions into Claude. The listing that gives this advice is the one for Intuit Accountant Suite.